A personal-training app keeps long chats with its members through the Messages API on `claude-opus-5-6`. Twenty turns in, the backend learns that the member's gym closes early today, and the coach should shorten its plans. The developer currently pastes such notes into the member's next message, where they count as ordinary user text.

Mid-conversation system messages are the intended tool. The app appends a message with `role` `"system"` to `messages` at the point where the instruction starts to apply:

```json
{
  "role": "system",
  "content": [
    {"type": "text", "text": "The gym closes early today. Keep workout plans short."}
  ]
}
```

The note is applied as a system instruction. Everything before it is unchanged, so the cached prefix (the opening part of the prompt held by prompt caching) is still read from cache on the next request. The feature requires a supported model, and `claude-opus-5-6` is one.